An operations analyst has been asked whether Claude could not only look up customer records but also create, change, and remove them. She wants the exact tool names before she answers.

The item listing in the Claude marketplace, which connects Claude to CRM (customer relationship management) data, names seven tools for working with CRM objects: `search_objects`, `get_object`, `list_object_types`, `get_object_schema`, `create_object`, `update_object`, and `delete_object`. By name, four of them cover searching, fetching, and inspecting object types and schemas, while three cover creating, updating, and deleting objects. The listing also includes a tool called `ask_item_assistant`. She can report that item gives Claude tools for both reading and changing CRM objects, including deletion.